**Q: I saw that moving to Claude Opus 5.5 cuts costs by 78%. Can I put that figure in our budget forecast?**

Only if your own measurements back it up, because the saving depends on the work. The 78% is the drop in cost per solved task from Claude Opus 5 to Claude Opus 5.5, each at default effort, on Anthropic's subset of the SWE-bench Pro coding benchmark. For typical workloads, the figure for that upgrade is 40%.

Sonnet shows a wider gap. Going from Claude Sonnet 5 to Claude Sonnet 5.5 saved 87% per solved task on the same subset, while the saving for most work is up to 30%. For a forecast, run both versions on your own traffic and compare cost per completed task.